A courier group's parcel-tracking unit is writing a thin API wrapper and wants to include only calls that will succeed today. Its Claude Console organization, linked to a Claude Enterprise parent, has Enterprise Frontier Safeguards, which turned on the Compliance API for the unit. The parent's Compliance API is still off.

Until the parent turns it on, only these endpoints work:

| Feature | Endpoints |
| --- | --- |
| Activity Feed, with Access Transparency events | `GET /v1/compliance/activities` |
| Flagged messages | `GET /v1/compliance/review/items/{item_id}` |
| Transparency log | Under `/v1/compliance/transparency_log/` |
| Safety Cases and Safety Notices | Under `/v1/compliance/review/cases` and `/v1/compliance/review/notices` |

Each requires a credential restricted to the unit's organization. Reading a flagged message takes an access token instead of a key. Every other endpoint returns an error.